**Q: The reference data behind the Claude for Healthcare fraud-detection skill is all public, right? What does it pull?**

Right. The skill's README describes it as "All public, all reproducible." The `fetch-reference.js` script pulls these datasets into a versioned database called `reference.duckdb`:

- NCCI (National Correct Coding Initiative)
- PFS RVU (Physician Fee Schedule relative value units)
- LEIE (List of Excluded Individuals/Entities)
- revoked/opt-out lists
- MCD (Medicare Coverage Database) coverage
- Part B/D/DME benchmarks
- ownership data
- 51-state Medicaid policy text

REFERENCE-DATA.md covers this data. Although the files are public, the NCCI, PFS and MCD datasets carry the American Medical Association's standard license notice, and using CPT in the tool requires a valid AMA CPT license.